`anthropic-ai/sdk` is the Composer package for the Anthropic PHP SDK, used to call the Claude API from PHP. The quickstart installs it in one command together with Guzzle 7, written as `guzzlehttp/guzzle:^7`. A script then makes the SDK classes available through `require 'vendor/autoload.php';`, and a file such as `quickstart.php` is executed with the `php` command.

```bash
mkdir claude-quickstart && cd claude-quickstart
composer require "anthropic-ai/sdk" "guzzlehttp/guzzle:^7"
# after creating quickstart.php:
php quickstart.php
```